Without entering a payment method on Claude Platform, a subscriber can experiment in the Claude Console playground, ship an application on the Claude API, run work on Claude Managed Agents, or build an agent with the Claude Agent SDK. All four kinds of usage are covered by the monthly API credits that come with a Claude Max, Ultra, or Team plan, once a Console organization has been linked to that plan.